The per-tool web settings `allowed_domains` and `blocked_domains` control which domains web search and web fetch may reach, and Claude Managed Agents (beta) lets a session change them midway. They are updated as part of `agent.tools` through `sessions.update()`, with the session `idle`. That array is a full replacement, so it must also keep the toolset's `default_config` and `configs` and each custom tool's `permission_policy`; otherwise the policy reverts to `always_allow` and the web tools come back on. New domain lists apply to the rest of that session and never propagate to the agent object.